While writing up results from the "Picking the Right Model" workshop at Code with Claude, a graduate student notices that his run covered 20 airline tasks, although the benchmark has more. He needs to describe the sample correctly in his notes.

The smaller count is deliberate. For the sake of time, the workshop's sweep, which runs an eval across models and inference settings, does not use all 50 tasks in Sierra's tau2-bench airline benchmark. It uses a difficulty-stratified subset of 20 tasks. The tasks were ranked by Haiku baseline pass rate across 3 trials. An accurate note would say that his numbers come from a 20-task, difficulty-stratified subset of the 50-task tau2-bench airline benchmark, and not from the full set.